"Summarize everything except the last five messages" is how a genealogy research bot chooses its cut point. With on-demand compaction on the Claude API (beta `compact-2026-09-04`), counting back from the end is the wrong method. The compaction request must contain exactly the `messages` of a request sent earlier.

Two constraints explain the rule. The kept turns, meaning those that stay verbatim after the summary, have to come directly after the summarized messages, with no gap. And the first kept message cannot be one that the API would merge into the last summarized message, which happens when both share a role or when the kept one is a `role: "system"` message.

An arbitrary count can land on such a boundary. The bot should pick an earlier request, send its messages with `"compaction": {"type": "summarize"}`, and keep whatever was appended afterward.